The Azure-hosted form of Microsoft Foundry, listed as Microsoft Foundry (hosted on Azure), offers per-message effort in beta for the Messages API on Claude Opus 5.5, Claude Opus 5, Claude Sonnet 5.6, Claude Sonnet 5.5 and Claude Haiku 5.5. Per-message effort changes the effort level partway through a conversation by means of a `system` message. These five models are half of the ten that Microsoft Foundry (hosted on Anthropic) supports for the feature.